**Letting OpenSSH run on locked-down Windows devices**

Where an application control policy decides which programs may start, Claude Desktop can use OpenSSH for remote sessions only if the client is permitted. The administrator first runs the version check (`ssh -V`) to identify the copy that Claude Desktop will use. Apart from Claude Desktop's own sign-in helpers, which need a separate rule, the policy needs entries for two files: that `ssh.exe` and the neighboring `ssh-keygen.exe`.